**Q: I've used AI tools for a couple of years, and I assumed the four parts of the 4D Framework were just equal steps in a row. Is there more structure to it?**

There is. In the 4D Framework from Claude Academy's AI Fluency for Small Businesses course, two of the four dimensions form an outer loop around every AI interaction, called the Delegation-Diligence loop. Delegation comes upfront, when you decide what is right to hand off. Diligence comes afterward, when you take responsibility for what comes back. The other two do the work in between: Description means communicating your vision so the model can act on it, and Discernment means judging the response and feeding that judgment forward.